**Briefing for admins and security teams: the webinar "Unified Claude: What it means for admins"**

*Background.* Anthropic says that Chat and Cowork are coming together into one simpler Claude experience on web, desktop, and mobile. Its name for the result is "unified Claude."

*The session.* "Unified Claude: What it means for admins" is an Anthropic webinar, available on demand. Anthropic invites admins and security teams to it. The session looks at what is changing for their organization as Chat and Cowork merge, when the change happens, and how to make the switch. The invitation also sets aside time for Q&A at the end.

*Speakers.* Three Anthropic staff members are featured. Dor Fledel and Mayank Malhotra represent Product, and Amelia Pedone represents Customer Success.

*Topics.* The agenda lists four things that viewers will learn:

1. How unified Claude simplifies the governance experience for admins.
2. Why unified Claude makes it easier for end users to use Claude for work.
3. How to run a security review for the unified Claude experience.
4. The rollout timeline, and what admins can do now to prepare.

The first item concerns the admin's own governance work, and the second concerns the people in the organization who use Claude. The third deals with reviewing the merged experience for security. The fourth covers both the schedule of the rollout and the preparation that can begin now.